# How to stop `set -e` from blocking sessions in a spawn-runner hook

This procedure is for a shell `spawn-runner` hook, the script that an orchestrator runs to start an on-demand runner in a Claude Code self-hosted environment (public beta on Team and Enterprise plans).

Under `set -e`, the hook ends at the first failing command and returns that command's status. The orchestrator treats exit 1 as retryable, while 2 or higher blocks the session at once. Ordinary failures often land in the blocking range: a missing command returns `127`, and `curl --fail` returns `22` on an HTTP error.

**1. Add the preamble.** Place it directly below the `#!` line, ahead of anything that can fail:

```bash
set -e
PERMANENT=; permanent() { printf '%s\n' "$*" >&2; PERMANENT=1; exit 2; }
trap 'rc=$?; [ "$rc" -eq 0 ] || [ -n "${PERMANENT:-}" ] || exit 1' EXIT
```

**2. Replace deliberate high exits.** The trap turns a bare `exit 2` or higher into exit 1. For an error that retrying cannot fix, write something like `permanent "namespace claude-runners does not exist"`. Make that call from the main shell, never within `$( )`, `( )` or a pipe.

**3. Remove `exec` from the last command.** It replaces the shell, so the trap never runs.

**4. Test the trap.** Insert `no-such-command` on the line right after `trap`, run the hook file from your shell, and check that `echo $?` prints `1`. Delete the test line afterwards.

**5. Release sessions that are already blocked.** Fixing the hook does not unblock them. Each stays blocked until a user sends it a new message, or an Owner selects **Retry** on it in the environment's **Activity** tab.